A role whose sessions are capped at an hour won't do for requesting zero data retention (ZDR) access on Amazon Bedrock from the command line, because the session must still have a full hour or more left. Pick a role in the account that permits longer sessions. Before running the commands that let you offer ZDR to your end customers, confirm that this role carries `sts:GetWebIdentityToken` along with `sts:TagGetWebIdentityToken`, and that the AWS CLI you have installed is at least version 2.42.0.